`cma-values.yaml` is the sandbox values file for self-hosted Claude Managed Agents on Kubernetes. Running sandboxes under `runc`, the standard container runtime, requires its `platform` to be one of three values: `eks`, `aks`, or `generic`. During a first install, work through the stack installation up to the point where this file is saved. Pause there, and do not run the last `helm install` yet.